**Our multi-model, multi-org setup never lost reasoning before**

*We've moved Claude Opus 5.5 conversations between models and organizations without thinking about it. Surely the newer model is at least as flexible?*

It's less flexible on this point. Thinking blocks from Claude Opus 5.5 carry over to several other models, and they have no tie to an account, which is why your setup has worked.

Claude Opus 5.6's blocks lack both properties. They don't carry over to other models, and they work only in the account that produced them or a linked one (organizations, on the Claude API). In other places the API drops them, and this can affect your application without any error being returned.